**Four misconceptions about preserved thinking on the Claude API**

Preserved thinking is the Claude API's check that earlier `thinking` blocks still belong to the conversation being sent. It runs on Claude Fable 5.2 and 5.1, Claude Mythos 5.2 and 5.1, Opus 5.5+, Sonnet 5.5+ and Claude Haiku 5.5.

**"Every integration has to change."** An application that leaves everything it already sent untouched, directly and indirectly, never notices the check. Only applications that rewrite earlier turns between requests are affected. They lose the reasoning after the edit point under `drop_block`, or have the request fail under `error`.

**"The API only checks that the model can read the block."** Readability by the current model is decided by a separate model check. The conversation check is different: the API recomputes a record of the conversation from the request as sent, and that record must match the block's `signature`.

**"Any compaction destroys the reasoning."** Who does the shortening decides the outcome. Truncation, client-side compaction, trimming old tool results later and dropping media under a size cap are all edits. Threshold compaction and context editing performed by the API itself are never edits, since the comparison is against the conversation the client sent.

**"Hundreds of failed requests mean hundreds of bugs."** A single edit to an earlier turn invalidates all thinking blocks that follow it, and each later request replaying the stale block fails once more. A request-level tally therefore exaggerates the damage.

One related worry concerns effort. Most edits that invalidate thinking restart the prompt cache as well, so the two disciplines are very nearly the same. A harness kept append-only for caching pays nothing extra for preserved thinking.